**Q: My saved charts for an initiating-coverage report come out grainy, the titles get chopped at the edge, and some have a big empty border. What am I doing wrong?**

The troubleshooting guide in Task 4 (Chart Generation) of the initiating-coverage skill in anthropics/financial-services gives a fix for each symptom. Pixelation means low resolution, so make sure `dpi=300` is set in `plt.savefig()`. Labels or titles cut off at the edges are fixed by passing `bbox_inches='tight'` to `plt.savefig()`. Too much white space around the chart is handled by calling `plt.tight_layout()` before saving. Combined for one file:

```python
plt.tight_layout()
plt.savefig('chart_01_stock_price_performance.png', dpi=300, bbox_inches='tight')
```

The order matters: the layout call comes ahead of the save.